Rosa maintains an open-source library and wants to leave notes for fellow maintainers in the project's instruction file for Claude Code, such as a reminder of who last reviewed a rule. The notes are for people, and she would rather they not be fed to Claude along with the instructions.

HTML comments in `CLAUDE.md` serve this purpose. Claude Code 2.1.72 changed them to be hidden from Claude when the file is auto-injected, meaning supplied to Claude automatically. The syntax is:

```
<!-- ... -->
```

Rosa puts her note in place of the dots. One condition limits the hiding: comments remain visible when the file is read with the Read tool. If `CLAUDE.md` is opened that way during a session, her notes appear along with the rest of the file, so the hiding applies only to auto-injection.